A freelance video editor has read about a model that turns a single photo into a clip, and she wonders when Claude would ever use it for her client work through the QuickDesign skill, found in the anthropics/claude-plugins-community repository.

That model is `seedance-2.0-i2v`, Seedance 2.0 Image-to-Video, and the skill allows it in only two cases. The first is that the user names it explicitly, for example by saying "use i2v". The second is that `seedance-2.0-r2v`, the Seedance 2.0 reference-to-video model, is unavailable or inactive in the model registry. The registry is checked with this QuickDesign CLI command:

```bash
quickdesign video models
```

Outside those two cases R2V applies, because the skill treats it as the universal default for everything UGC (user-generated content). If the editor wants i2v while R2V is active, she has to ask for it by name.